Federated agent access lets Claude Tag prove its identity to a customer's systems with a short-lived signed token, and part of its setup happens outside the Claude console. The customer's own cloud or gateway administrator configures the system that accepts the token. Depending on the connection type, that person is the gateway operator, the AWS or Google Cloud IAM administrator, or the operator of the authorization server.